**Q: Our CRM task list is barely maintained, and Zocks isn't always available. What happens to Relationship Signals in `/pre-meeting`?**

The section still gets filled from whichever is available: the meeting-intelligence tool (for example Zocks) or CRM notes. In the Claude for Financial Advisors plugin, the `/pre-meeting` skill says that Relationship Signals does not wait on both, and it never blocks on the task list being empty or unmaintained. If both the meeting-intelligence tool and CRM notes are unavailable, the section isn't omitted from the prep doc. Claude is told to mark it as pending, under what the skill calls its Connector Placeholder Convention:

```
— pending [meeting-intelligence tool / CRM notes]
```